**We run a team retro every couple of weeks and I'd love for Claude to take part in the brainstorming. Does Claude have anything like a shared board?**

Yes, Claude Whiteboards. It is the kind of Claude artifact best for a shared board where you map out ideas with your team and with Claude. Running a retro is one of its typical uses, and planning a launch is another. Claude Whiteboards is in beta and is offered on paid plans, so check which plan you are on first. It is one of Claude's named kinds of artifacts for common work, which means you can request it by name or just describe the session and let Claude pick the kind that fits.